# General changes in Claude Desktop v18.35363.2

Three changes in the Claude Desktop release of 2026-12-04 were listed as general, not tied to the Code tab. They concern the build that a computer runs, the names of files that the app writes, and the files that plugins read.

The first affected Windows on Arm computers. Some of them run the x64 version of Claude. From 18.35363.0 on, such an install moved to the Arm version at its next update. The starting point is 18.35363.0 and not 18.35363.2, because many computers received that build first and one set of notes covered both.

The second affected file names. When a download or an automatic save skips the save dialog, the app began replacing characters such as ampersands, quotes and emoji with underscores. A person who searches for a name with an ampersand in it, such as `R&D notes.txt`, should look for an underscore in that position. The change was described only for downloads and automatic saves that bypass the dialog, and the three kinds of character are examples, not a full list.

The third affected plugins that bring connectors. A text file can open with a byte-order mark, a marker that doesn't show as visible text. After this release, a plugin loads no connectors from a file that starts with one, and `.mcp.json` is the typical case. The app reports the problem on the plugin's page, where it gives the file's name along with the way to fix it. One group of plugins was left out of the rule: those that an organization provisions in third-party deployments, where Claude Desktop is set up with a third-party provider.